# Which Claude Code version does your agent view habit need?

Agent view is the Claude Code screen, opened with `claude agents`, where you dispatch background sessions and attach to them. It is in research preview, and its keyboard and mouse behavior has shifted across releases. Find your habit below to see which release first behaved the way you expect.

**You rest the mouse on the list while it is grouped by directory.** You need v2.1.225 or later. That release made hovering highlight a row and leave the dispatch target alone, so the directory for the next session stayed put. Earlier, passing the pointer over a session from another project silently redirected the next dispatch. To change the target on purpose, click the row or select it with the arrow keys.

**You leave the prompt in vim NORMAL mode.** Version 2.1.219 is the minimum. It let `←` on an empty prompt open agent view from NORMAL as well as INSERT, and showed the footer's `←` hint in NORMAL. On older releases the key did nothing in that situation.

**You use vim editor mode and press `Esc` while drafting a task in agent view.** Choose v2.1.239 or later. It made `Esc` in agent view's input move from INSERT to NORMAL and preserve the text, as the main prompt does. Releases before it cleared the input.

**You work on Windows and press `←` right after attaching.** Version 2.1.218 added a check for a press within about half a second of attaching. Claude Code showed `Ambiguous ←, press again to detach` and waited for the second press before detaching.

Of these four releases, v2.1.239 is the latest.